Validating an app manifest, exporting one from an existing app, and updating an app from one are three separate calls in the Zoom Marketplace API. Validation needs no app ID in its path: `POST /marketplace/apps/manifest/validate` (`validatingManifest`). Export is `GET /marketplace/apps/{appId}/manifest` (`getAppManifest`), and the update is `PUT /marketplace/apps/{appId}/manifest` (`updateAppByManifest`). In `marketplace-apps.md`, the Zoom plugin's inventory, these three make up the whole Manifest tag.